**Runtime code and designer code in Dx Reporting**

The Dx Reporting plugin in the Claude marketplace approaches the construction of a DevExpress report from two directions. Its listing names both runtime report creation and safe `*.Designer.cs` edits among the things it covers, next to web and desktop viewer/designer integration, report storage, customization, and export to PDF, XLSX, DOCX and other formats.

Runtime work falls to the skill `devexpress-reports-core`. This skill is for building, changing and fixing reports in code with the XtraReports runtime API, on .NET as well as .NET Framework. Its subject matter includes `XtraReport` classes, bands, the `XRLabel` and `XRTable` controls, expressions, group totals and page numbers.

Designer work falls to `devexpress-visual-studio-rider-report-design`. This skill is for creating and modifying XtraReport layout code in two development environments, Visual Studio and JetBrains Rider. It covers writing and editing `*.Designer.cs` files, the structure of `InitializeComponent`, bands and controls. Bands therefore appear in the scope of both skills: in the first as part of the runtime API, and in the second as part of the layout code.

The plugin also includes one agent on the designer side, DevExpress Report Designer Expert. It is described as an expert agent for creating and modifying XtraReport layouts in the same two environments, Visual Studio and JetBrains Rider. The agent works with `.Designer.cs` files and with the Report Designer surface.